**Where memories last when each session gets its own sandbox**

The files that an agent edits inside a self-hosted sandbox are a local copy, and the durable version of each memory sits in the memory store that the worker syncs to. For that reason you can leave host bind mounts for memory directories out of your Claude Managed Agents (beta) configuration. What you do build into the image is a `/mnt/memory` directory that is writable, which the sandbox-per-session pattern requires.